**Q: I've written Go for years, so when the weather API call fails inside my MCP tool handler, I assume I just `return nil, nil, err` like anywhere else?**

The Go weather server in the Model Context Protocol (MCP) tutorial handles it differently. When a National Weather Service request fails, its handler returns an `mcp.CallToolResult` containing a readable `mcp.TextContent` message, sets `IsError: true`, and leaves the Go `error` return value as `nil`:

```go
if err != nil {
	return &mcp.CallToolResult{
		Content: []mcp.Content{
			&mcp.TextContent{Text: "Unable to fetch forecast data for this location."},
		},
		IsError: true,
	}, nil, nil
}
```

The failure is reported inside the tool result itself. The `get_forecast` tool uses this same MCP Go SDK pattern for its other failures, with the messages "Unable to fetch forecast URL.", "Unable to fetch detailed forecast." and "No forecast periods available."